A hospital system on Claude Enterprise moves from the earlier HIPAA configuration, which covered Claude Code (local mode) and Cowork (local mode), to the unified one. Afterward, a developer's Cowork tasks in Claude Desktop can't download dependencies that worked last week.

Applying the unified HIPAA configuration, including a move from the earlier one, turns off the **Allow network egress** toggle unless an Owner accepted its terms. With it off, the virtual machine that runs Cowork's shell commands reaches only `anthropic.com` and `claude.com` hosts, plus the OpenTelemetry collector if Cowork monitoring is set up.

If tasks need other hosts, the developer asks an Owner to turn the toggle on under **Code execution** in **Organization settings > Capabilities**. The unified configuration can turn off other settings too, so the Owner should review those as well.